**Q: I was reading the LinkedIn before/after in Tribe AI's Brand Voice plugin. Which voice traits is the rewritten post supposed to show?**

It shows four, according to the annotations in the brand-voice-enforcement skill, which use a fictional B2B SaaS company. The post is Data-driven because it opens with a statistic ("The average sales rep spends 4.2 hours/day on tasks that don't close deals") where the generic draft said "Excited to announce". Confident comes from citing specific research: 50,000 activities across 200 teams. Innovative means describing what's new without hype. The fourth attribute is a negative one, NOT hype-driven: the phrase "change the way sales teams work" is gone, and measurable outcomes take its place. The figures are illustrative and get replaced with the user's own data during enforcement.